**Q: The Claude Code leaderboard stops at ten people, but we have far more developers than that. I guess there's no way to see the rest?**

There is. The **Leaderboard** chart in the Claude Code analytics dashboard displays only the top 10 users, but it carries an **Export all users** button. Clicking it downloads contribution data for every user as a CSV file, which you can use for custom reporting. You'll find the chart at claude.ai/analytics/claude-code, which Admins and Owners can view on Claude for Teams and Claude for Enterprise plans. The chart appears with contribution metrics enabled; that feature is in public beta and tracks PRs and lines of code shipped with Claude Code assistance.